A supervisor reviewing a file wants to trust that the other options listed were ones the advisor really thought about. The Rebalance Rationale Memo in Claude for Financial Advisors, an Anthropic plugin, sets a rule for this in section 5, Alternatives Considered.

Only an approach that the advisor actually weighed and set aside belongs there, along with the reason. The template names three examples, each valid only where the advisor considered it: a rebalance funded from new contributions, a partial rebalance to the band edge (the limit of the allowed allocation range), and deferring to the next tax year. Its instruction to Claude is explicit: "Never an alternative this draft invented on their behalf." When nothing has been weighed yet, Claude is told to write "— advisor to complete". A supervisor who sees that phrase knows the advisor still has to supply the entry.